**How to bring Claude Desktop's MCP servers into Claude Code**

MCP (Model Context Protocol) servers give Claude access to outside tools, databases and APIs. If you already set some up in Claude Desktop, Claude Code can import them. The import works only on macOS and on Windows Subsystem for Linux (WSL), where it reads the Claude Desktop configuration file from its standard location.

**Step 1. Start the import.**

```bash
claude mcp add-from-claude-desktop
```

To place the servers in your user configuration, add the scope flag:

```bash
claude mcp add-from-claude-desktop --scope user
```

**Step 2. Choose servers.** An interactive dialog opens, and you pick which of the Claude Desktop servers to import.

**Step 3. Read the output for rejected names.** Every server name added through a `claude mcp` command is limited to letters, numbers, hyphens and underscores. Claude Desktop has no such rule, so one of its servers may have a space or another character in its name. That server can't be imported. Claude Code reports each name it rejects, skips that server, and goes on to import the other servers you selected.

**Step 4. Confirm the result.**

```bash
claude mcp list
```

Compare the list with what you selected. A server whose name follows the character rule keeps the name it had in Claude Desktop. The exception is a collision: when a server of that name already exists, the imported one receives a numerical suffix, for example `server_1`.